Checking how much of your plan you've used, or what a session has cost, takes one command in the Claude Code VS Code extension. The dialog it opens doesn't look the same for everyone, because your sign-in method decides the figures: plan limits for a claude.ai subscription, and session cost with token usage for sign-ins that have no plan limits. To open it, enter this in the chat panel's prompt box:

```
/usage
```